**Extended thinking yields to a prefill**

Extended thinking is requested in the Claude Messages API by setting `thinking.type` to `enabled`. On Claude 4.5 and earlier models, it has no effect in a request that also contains a prefill, meaning an `assistant` message placed last in `messages`. The API accepts the combination without an error and treats thinking as off. As a result, the response contains no `thinking` block. This differs from two other prefill limits on these models, trailing whitespace and `output_config.format`, which each cause a 400 error.